Before rerunning the installer to fix an address, a developer at a vinyl record shop has two worries: that the existing signing authority will be overwritten, and that she won't be able to tell a good run from a bad one. The shop's Docker Compose server connects Claude Enterprise to its stock list.

The setup component of a Claude Enterprise MCP tunnel on Docker Compose writes its certificate authority (CA) and the proxy's server certificate to `data/` in the deployment directory. When it finds a CA already there, it keeps that CA. For the second worry, read the last line of the log. A successful run ends with:

```
init completed successfully
```

If setup fails instead, correct the setup error and repeat the command. After a successful run, apply the change on the first host.